Beekeepers using a hive-tracking app export a season of scale readings and want trends. The developer's stopgap is to summarize the file in her own backend and send Claude a few averages, which hides the detail that users ask about.

Claude can work on the file itself through the code execution tool, a sandboxed container where it writes and runs code. Three steps are involved: upload the file with the Files API, point to it in the user message with a `container_upload` content block, and include the tool in the request. In Python:

```python
from pathlib import Path
import anthropic

client = anthropic.Anthropic()

file_object = client.files.upload(file=Path("data.csv"))

response = client.messages.create(
    model="claude-opus-5-6",
    max_tokens=4096,
    messages=[
        {
            "role": "user",
            "content": [
                {"type": "text", "text": "Analyze this CSV data"},
                {"type": "container_upload", "file_id": file_object.id},
            ],
        }
    ],
    tools=[{"type": "code_execution_20250825", "name": "code_execution"}],
)
```

The block's `file_id` is the `id` that the upload returned.